**Q: Some of my requests are hard and some are easy. Do I have to decide for each one how much Claude should reason?**

Not on models that support adaptive thinking, the mode in which Claude itself determines when to think and how much. You turn it on with:

```text
thinking: {type: "adaptive"}
```

Claude 4.6 and later models support it, and so does Claude Mythos Preview. It is the recommended choice for agentic work, including multistep tool use, complex coding, and long-horizon agent loops. Thinking pays off most in two situations: complex reasoning that takes several steps, and reflection after a tool returns its result.